**The `tool_result` block and its two sibling types**

`tool_result` is one of three content block types in Compliance API local session transcripts (Claude Enterprise, sessions on users' machines); the others are `text` and `tool_use`. It holds `tool_use_id`, `name`, `is_error`, `truncated` and a `content` array of `text` entries:

```json
{
  "type": "tool_result",
  "tool_use_id": "toolu_01AbCdEfGhIjKlMnOpQrSt",
  "name": "Read",
  "is_error": false,
  "content": [{"type": "text", "text": "def test_login_expiry():\n    ..."}],
  "truncated": false
}
```

MCP calls and results, and most server tool calls and results, are normalized into `tool_use` and `tool_result`. Any other block type is replaced by a `[<block type> content not shown]` placeholder.